**Why does an exported variable vanish on Claude's next command?**

*Claude Code ran `export APP_ENV=staging`, and one command later `$APP_ENV` was empty. How do I make it last?*

Separate commands from the Bash tool don't share a shell process, so a variable set with `export` in one command isn't available in the next. To keep variables across Bash commands, put them in a shell script and set `CLAUDE_ENV_FILE` to that script before you launch Claude Code.

```bash
# ~/claude-env.sh
export APP_ENV=staging
```

```bash
export CLAUDE_ENV_FILE=~/claude-env.sh
```

Start Claude Code after that. If the values need to be computed dynamically, use a SessionStart hook to populate the file.